**InstructionsLoaded hook, Claude Code: how do I know which file loaded, and whether it's mine or the project's?**

Two input fields answer that, delivered in addition to the common input fields. `file_path` is the absolute path to the instruction file that was loaded, such as a `CLAUDE.md`. `memory_type` is the scope of that file, one of `"User"`, `"Project"`, `"Local"`, or `"Managed"`. A project file loaded at session start looks like this:

```json
{
  "session_id": "abc123",
  "transcript_path": "/Users/.../.claude/projects/.../transcript.jsonl",
  "cwd": "/Users/my-project",
  "hook_event_name": "InstructionsLoaded",
  "file_path": "/Users/my-project/CLAUDE.md",
  "memory_type": "Project",
  "load_reason": "session_start"
}
```

The four scope values are capitalized, so compare against them as written.